When operators join task sessions from their mobile devices, a React Native app on the Zoom Video SDK can use helper modules to handle audio and video controls and remote assistance patterns. That guidance comes from the Video SDK skill of the Zoom Plugin, a partner-built Claude plugin in the anthropics/knowledge-work-plugins GitHub repository, which labels the scenario enterprise field collaboration.